Priya leads a five-person team that works in one mobile app repository. She wants her contributors to share a formatter plugin, and she has no reason to push it to the rest of the company. Claude Code supports this scope: she sets two keys in the repository's `.claude/settings.json`. `extraKnownMarketplaces` registers a marketplace, which is a catalog of plugins, and `enabledPlugins` names the plugins to enable from it.

```json
{
  "extraKnownMarketplaces": {
    "your-marketplace": {
      "source": { "source": "github", "repo": "your-org/your-marketplace" }
    }
  },
  "enabledPlugins": {
    "code-formatter@your-marketplace": true
  }
}
```

Folder trust limits the first key. Claude Code honors the repository's `extraKnownMarketplaces` entries only in a folder the contributor has trusted. In an untrusted folder it skips them and prints no message, so trust is worth checking when a teammate reports that the marketplace never appeared.